`stop_reason: "refusal"` marks a Messages API response in which the request was declined. Code that calls Claude Mythos 5.2 should handle this value and read `stop_details.category` before it looks at the response content. A migration from Claude Mythos 5.1 includes further work beyond refusal handling: re-run the effort sweep, establish new baselines for cost and latency, and review the system prompts, skills and other instructions being carried over from the earlier model.